With the Models API, developers on Claude Platform can look up a Claude model's limits and capabilities programmatically. Claude Opus 5.5, identified on the Claude API as `claude-opus-5-5`, is one of the models that can be queried this way. Software can therefore ask for this information directly, without a person copying the values from a specification table.